Certain Claude Code plugins can't be switched off, the built-in guard among them. They belong to the group of plugins that come built into Claude Code itself. For the members of that group that do allow a choice, the place to enable or disable them is the `/plugin` panel. You can recognize the group by the plugin id, which ends in `@builtin`.